Dmitri is testing two things in Anthropic's C# SDK: how the client behaves when an environment variable is set, and what warning text reaches standard error. He is concerned that his tests could collide with others running at the same time.

The anthropic-sdk-csharp repository has an xunit collection for each situation. Tests that mutate environment variables join this one, which is defined with parallelization disabled:

```csharp
[Collection("EnvVarMutating")]
```

Tests that redirect `Console.Error` share this one, so that they don't interleave with each other:

```csharp
[Collection("console stderr")]
```

The repository's CLAUDE.md guide also expects both kinds of test to restore what they change. Dmitri's first test puts the variable back to its earlier value, and his second resets `Console.Error` when it finishes.